**Q: I'm new to this. What kind of Kubernetes objects do I write to run Claude apps gateway on Amazon EKS?**

You need three ordinary ones: a Deployment, a Service and an Ingress. In the AWS example, the Deployment is configured with these settings:

- `serviceAccountName: gateway`, the service account annotated with the IAM role that supplies Amazon Bedrock credentials
- the gateway's configuration file, `gateway.yaml`, mounted from a ConfigMap
- the secrets mounted at `/secrets`
- a readiness probe pointed at `GET /readyz`

The Ingress is the front end. The AWS Load Balancer Controller manages it and provisions an internal Application Load Balancer from it. Treat the whole arrangement as a working example to adapt to your environment, since it is not a supported production deployment.